The design rules in the anthropic-sdk-typescript `CLAUDE.md` begin by asking how the repository already does something. A new sibling follows the shape of the existing ones, and a shared helper is extended rather than copied into a feature's folder. A helper with one caller is inlined. When a helper is extracted, every existing caller moves to it in the same PR. A cache is added only for a cost that has been measured, and the PR gives the number.